**Q: Hook, subagent or plugin: how does claude-automation-recommender choose between them?**

Its decision framework gives each type its own triggers. The claude-automation-recommender skill, in the claude-code-setup plugin, recommends hooks (automatic actions on tool events) for repetitive post-edit actions such as formatting and linting, protection rules such as blocking sensitive file edits, and validation checks such as tests and type checks. It recommends subagents (specialized reviewers or analyzers) when specialized expertise like security or performance is needed, for parallel review workflows, and for background quality checks. Plugins, which are installable collections of skills, fit when you need multiple related skills, want pre-packaged automation bundles, or are after team-wide standardization.